**When an empty struct literal is enough: zero values in Anthropic Go SDK tool params**

Go gives every unset struct field a zero value, and the Anthropic Go SDK relies on this for Anthropic-defined tools, the ready-made tools such as web search that a Claude API request can switch on. Each such tool has a struct whose name carries a version date and ends in `Param`. Its `Name` and `Type` fields are `constant.*` types, and their zero value marshals to the correct JSON. A developer therefore writes nothing between the braces:

```go
Tools: []anthropic.ToolUnionParam{
    {OfWebSearchTool20260318: &anthropic.WebSearchTool20260318Param{}},
},
```

That literal is a full declaration of the web search tool. Neither a name nor a type has to be supplied.

One family breaks the pattern. The two tool-search params, `ToolSearchToolRegex20251119Param` and `ToolSearchToolBm25_20251119Param`, define `Type` as a string enum, not as a constant type. The developer has to assign the enum value, so a bare `{}` is not a valid way to declare either of them. Each variant has its own value:

```go
regexSearch := anthropic.ToolSearchToolRegex20251119Param{
    Type: anthropic.ToolSearchToolRegex20251119TypeToolSearchToolRegex20251119,
}

bm25Search := anthropic.ToolSearchToolBm25_20251119Param{
    Type: anthropic.ToolSearchToolBm25_20251119TypeToolSearchToolBm25_20251119,
}
```

The enum names are long but regular. Each one repeats the tool's versioned name twice, with the word `Type` in the middle. The BM25 spelling has an underscore between `Bm25` and the date in both halves, while the regex spelling runs `Regex` directly into `20251119`. Like every other tool param, these values are then wrapped in a `ToolUnionParam` through the matching `Of*` field before going into `Tools`.